Kenji, a site reliability engineer, collects Claude Code's OpenTelemetry events and built a chart that relies on the arguments passed to each tool call. After his team updated Claude Code in late March 2026, the tool events kept arriving but the chart went blank. He spent an hour checking his collector before looking at the release notes.

The collector was fine. Claude Code 2.1.85 (March 26, 2026) gated `tool_parameters` in OpenTelemetry `tool_result` events behind an environment variable, `OTEL_LOG_TOOL_DETAILS=1`. From that version on, the `tool_parameters` data appears in those events only when the variable is set. Kenji restores his chart by setting it in the environment where Claude Code runs:

```bash
export OTEL_LOG_TOOL_DETAILS=1
```

Teams whose dashboards don't use `tool_parameters` can leave the variable unset.